Staring at an empty checklist, a climbing-gym chain's developer isn't sure what to demand of an agent-written report on rival gyms' membership fees.

In Claude Managed Agents, a `user.define_outcome` event carries a rubric that each iteration is graded against. A starter rubric is a list of concrete criteria covering file location, sourcing, structure, freshness and completeness. As a Python string:

```python
STARTER_RUBRIC = """# Report rubric - starter, tune the criteria
- Output is a single `report.md` in /mnt/session/outputs/
- Every claim cites a source URL
- Includes a summary table with one row per competitor
- Prices are current as of the run date and each row says where it was read from
- No placeholder text, TODOs, or empty sections remain
"""
```

It is passed as `"rubric": {"type": "text", "content": STARTER_RUBRIC}`. These lines are a starting point, and the developer tunes them to the gym report.